`sandbox_egress_restricted` is an error code that the Claude API's Add Federation Rule Workspace endpoint (beta, `POST /v1/organizations/federation_rules/{federation_rule_id}/workspaces`) can return with HTTP status 403. The code appears as the value of `error.details.error_code` in the response body. Besides this code, the endpoint, which enables a workload identity federation rule for a workspace, can also return the Claude API's general HTTP errors.